A PowerPoint deck reaches JPEG form by way of an intermediate PDF in the workflow that Anthropic's pptx skill (anthropics/skills) gives Claude. Stage one produces the PDF through LibreOffice:

```bash
python scripts/office/soffice.py --headless --convert-to pdf output.pptx
```

Stage two reads `output.pdf` and renders it as JPEG images, with `slide` as the start of each filename:

```bash
pdftoppm -jpeg -r 150 output.pdf slide
```

The tool behind the first stage is the skill's `soffice.py` script, and the tool behind the second is `pdftoppm`.